**Comparing the two components of the Techpool plugin for Claude**

The Techpool plugin in the Claude marketplace bundles a connector and a skill. Both concern Techpool field service operations, and the marketplace listing describes each of them in a different way.

| | Connector | Skill |
|---|---|---|
| Name | Techpool | techpool |
| How the listing describes it | "Connects to mcp.techpool.tech" | "Work in a company's Techpool account (field service operations) through the Techpool MCP server." |
| What the entry specifies | The address it connects to | What it is for and when to use it |

The connector's entry is about access. It is the Techpool MCP connector, the route through which the plugin as a whole brings missions, schedules, field work reports, timesheets, expenses, invoices and clients into Claude.

The skill's entry is about a task and the occasions for it. After stating that the skill works in a company's Techpool account by way of the Techpool MCP server, the description lists the kinds of question that call for it: field work reports or service reports, timesheets and hours, and technicians. On the listing, that description trails off with an ellipsis after "technicians", so these topics are the visible start of the list and should be read as examples.

Two subjects appear both in the plugin's overall summary and in the visible part of the skill's description: field work reports and timesheets.